Refusals and fallback carry a stable listing on seven platform entries: the Claude API, Amazon Bedrock, Amazon Bedrock (bedrock-runtime), Claude Platform on AWS, Claude Models on Google Cloud (Anthropic managed), Claude Models on Google Cloud (Google managed) and Microsoft Foundry. A refusal is a safety classifier's decline, and fallback is a retry on another model. Two particular retry approaches, server-side fallback and client-side fallback, remain in beta despite that stable listing.